**The data controls API: `data_controls.update`**

The data controls API tells Anthropic which buckets and keys to use when a platform offers Enterprise Frontier Safeguards (EFS, in beta) on Claude models on Google Cloud. In the Python SDK, the `update` method takes a project number, a `cmek` (customer-managed encryption key) setting, and a `storage` setting. The call needs admin access, since a Console Admin API key can't save these.

```python
project_number = "123456789012"

client = anthropic.Anthropic()

controls = client.beta.organization.providers.google.projects.data_controls.update(
    project_number,
    cmek={
        "type": "enabled",
        "external_key_ids": {"us": "ekey_011CZkZFr7KpXc4nMgSvQh3w"},
    },
    storage={
        "type": "enabled",
        "buckets": {
            "us": {
                "project_number": "BUCKET_PROJECT_NUMBER",
                "bucket_name": "YOUR_BUCKET_US",
            },
        },
    },
)
```